**Q: We're rolling out claude.ai on a Team plan next week. My understanding is that once Anthropic's inbound IP ranges are open in the firewall, we're finished. Right?**

Not quite. The inbound ranges are the addresses your network connects to for the Claude API, Claude Console and claude.ai, and a network that restricts outgoing traffic does need them. But claude.ai and Claude Console also load resources from other hosts, which those addresses don't cover.

Sign-in is one example. It loads a browser check from hCaptcha, and it can fail when that check is blocked. Allow these hosts as well so the check can load:

```text
hcaptcha.com
*.hcaptcha.com
```

Treat hCaptcha as one example of such a host rather than the full set.